A backend developer named Tomás is wiring up an internal tool that opens flagged Claude API messages. His database has its own row numbers, ticket numbers and the IDs that Claude API responses carried, and he isn't sure which value belongs in the URL.

For Get Review Item, the beta Compliance API endpoint at `GET /v1/compliance/review/items/{item_id}`, the path parameter `item_id` is a string holding the ID of the item. When the item is a message, that means the message's own ID, such as `msg_...`. Tomás can take it from either of two places: the ID as his client received it, or the ID as a review case lists it.

```bash
curl https://api.anthropic.com/v1/compliance/review/items/msg_013Zva2CMHLNnXjNJJKqJ2EF \
    -H 'anthropic-version: 2026-10-21' \
    -H "Authorization: Bearer $ANTHROPIC_API_KEY"
```

The message ID his service logged from the response is therefore the value to pass.